**A looping session can get Agent Proxy calls refused**

Stop any Claude Code session that is caught in a loop behind your self-hosted Agent Proxy. Such a session can drive the request count from sessions behind your proxies unusually high, and Anthropic may respond by refusing the calls that the proxy makes. The refusal can surface on session requests as `proxy unavailable: the Anthropic API could not be reached`.